# Troubleshooting raw audio for a Zoom Linux bot in Docker

**Why might raw audio fail in a container?**
The Zoom plugin's `meeting-sdk/linux` skill (anthropics/knowledge-work-plugins) names PulseAudio as the #1 issue for raw audio in Docker. The Zoom Meeting SDK for Linux depends on PulseAudio and a config file for raw audio, and running headless, without a GUI, does not lift that requirement.

**Is PulseAudio already among the dependencies?**
It appears in both of the skill's lists. On Ubuntu, `apt-get install -y` installs pulseaudio with build-essential, cmake, libglib2.0-dev, libcurl4-openssl-dev, libx11-xcb1, libxcb-xfixes0, libxcb-shape0, libxcb-shm0, libxcb-randr0, libxcb-image0, libxcb-keysyms1 and libxcb-xtest0. On CentOS, `yum install -y` installs pulseaudio with cmake, gcc, gcc-c++, glib2-devel, libcurl-devel, libxcb-devel, xcb-util-image and xcb-util-keysyms. The audio fix also adds `pulseaudio-utils`.

**What does the fix look like?**
It has three parts: install the two packages, write `~/.config/zoomus.conf` with `system.audio.type=default` under `[General]`, and start PulseAudio with two virtual devices named `virtual_speaker` and `virtual_mic`.

```bash
apt-get install -y pulseaudio pulseaudio-utils

mkdir -p ~/.config
cat > ~/.config/zoomus.conf << EOF
[General]
system.audio.type=default
EOF

pulseaudio --start --exit-idle-time=-1
pactl load-module module-null-sink sink_name=virtual_speaker
pactl load-module module-null-sink sink_name=virtual_mic
```

**Is the SDK intended for Docker?**
The skill presents it that way. Its key features include headless operation for Docker and server deployments, pre-built Dockerfiles for CentOS and Ubuntu, and PulseAudio virtual devices. The same list covers a GLib event loop for async callbacks, breakout rooms managed from code, in-meeting chat in both directions, and control of raw, local and cloud recording.